**We're writing Terraform-style configs for Claude API access from Google Cloud, and I'd like to keep the resource count low. One federation rule for all environments, fine?**

Create a separate federation rule for each environment instead. In Workload Identity Federation (WIF), a Google Cloud workload trades its Google-signed identity token for a short-lived Claude API access token, and the federation rule decides which tokens are accepted. When production and staging each have their own rule, you can revoke one and the other environments keep working.

The place to consolidate is the federation issuer. A single issuer, `https://accounts.google.com`, covers Cloud Run, Cloud Functions, App Engine, Compute Engine, and GKE with Workload Identity. Register it once, then tell workloads apart with rules.